**Q: We're taking the commerce-agents merchant MCP server to production with many stores. Can the agent just pass the merchant ID as a tool parameter?**

No. The merchant-mcp-server README in anthropics/commerce-agents says that neither the merchant nor the operator is ever a tool argument. The reference server reads them from `MERCHANT_MCP_MERCHANT_ID` and `MERCHANT_MCP_OPERATOR` and acts for one store and one operator. A production server, according to the README, derives both from the authenticated request instead. It builds a `MerchantSessionContext` per connection from them, and it keys the executor, the ledger and memory by that identity. The README also says to put the server behind HTTPS, with a credential registered in a Managed Agents vault.